# Worked Example: Shipping an Entrypoint Edit in the riv2025 Coding Agent Demo

Suppose a developer working from Anthropic's archived `riv2025-long-horizon-coding-agent-demo` (built for AWS re:Invent 2025, no longer maintained) makes three edits: one to the SSM parameter instructions in `bedrock_entrypoint.py`, the main orchestrator; one to an environment variable default in the `Makefile`; and one to a file in `.github/workflows/`.

**Reviewing the Python edit.** The developer's new text puts JSON inside an f-string, Python's formatted string literal. The repository's CLAUDE.md warns that such JSON braces must be double-escaped, written as `{{` and `}}`, and says this has been a source of bugs in SSM parameter instructions. The developer checks each brace before continuing.

**Sorting the other two edits.** Neither one needs an image rebuild or a CDK deploy. GitHub Actions picks up the workflow change from `main`. The new `Makefile` default is applied with `make update-runtime-env`.

**Running the deployment sequence.** The full sequence has five steps, and the developer applies each condition in turn:

1. `make deploy-infra` is for changed CDK stack resources. None changed, so it is skipped.
2. Building the Docker image and pushing it to ECR, the AWS container registry, is required because `bedrock_entrypoint.py` changed.
3. `make update-runtime-env` is optional in general but applies here, since an environment variable changed.
4. `make reset` prepares a fresh run.
5. `make launch` starts a session, unless the developer leaves it to the issue-poller workflow to trigger one.

After the image push, the remaining commands are:

```bash
make update-runtime-env
make reset
make launch
```